**Q: Before I let crm-autopilot tidy up my Salesforce pipeline, I want to confirm something. It won't move deal stages or change amounts, correct?**

Correct. The `crm-autopilot` skill in Anthropic's small-business plugin never writes `StageName` or `Amount` on an Opportunity. It flags them and defers, on the grounds that stage drives the forecast the owner reports to other people.

Two Opportunity fields can be written, only in the skill's cleanup path and only on approval. `NextStep` is proposed from the next step the skill extracted, and `CloseDate` is proposed when the evidence names a date. The skill also never creates an Opportunity unprompted and never closes one.